**Our network team hates duplicate firewall entries and wants one path prefix for self-hosted Claude Managed Agents after we leave 0.16.0. Which should survive, `/cma-onprem/` or `/cma-server/`?**

Both have to stay, because different components use each prefix. The new release calls `/cma-server/`. Old sandboxes and the console on your server continue to use `/cma-onprem/`.

For an upgrade from 0.16.0 or earlier, take every proxy or firewall rule that you have for `/cma-onprem/` paths and add an equivalent rule for `/cma-server/`, leaving the originals in place. Without the new rules, requests to the new release can fail. Renaming the existing rules is the wrong fix as well, since it removes the entries that old sandboxes and the console still depend on.